Kenji, a backend developer, is writing up an outage. He needs to set apart a customer's exact words, paste a few log lines, and break one address across two lines without starting a fresh paragraph. Claude Docs has a block shortcut for each need. For the customer's words, Cmd+Shift+B on a Mac (Ctrl+Shift+B on Windows) makes a quote block. For the log lines, Cmd+Option+C (Ctrl+Alt+C on Windows) makes a code block. For the address, Shift+Return (Shift+Enter on Windows) adds a new line while staying in the same block. The quote shortcut differs from bold, Cmd+B or Ctrl+B, only by the Shift key.